**Q: I've built on the native Claude Platform for a while and like getting betas early. I figure that going through Claude Platform on AWS means waiting a long time for new features. True?**

Typically not. Anthropic says that on Claude Platform on AWS, new features and betas typically arrive the same day as on the native Claude Platform. The option gives developers access to the full Claude Platform, and Anthropic operates it. That sets it apart from Claude on Amazon Bedrock, where developers build with Claude models through AWS's own service.